**Four mistaken beliefs about Claude Enterprise project tags**

Teams that adopt project tags, a beta feature for labeling claude.ai projects so that reports can group usage and cost, often start with one of these assumptions.

*"The tag in claude.ai is the whole label."* The claude.ai interface uses the word "tag" for what the Admin API calls a tag key, meaning the category that you report on, such as `team` or `cost_code`. The code assigned under that category, such as `CC-4410`, is the value. A project tag is the pair of key and value.

*"One project can be split between two cost codes."* Each tag key holds a single value on a given project, so a project can't carry both `CC-4410` and `CC-2075` under `cost_code`. It can carry several different keys, though. A project with `cost_code` `CC-4410` and `team` `research`, and another with `CC-4410` and `team` `legal`, add up to one total when the report is grouped by `cost_code`. A project marked `CC-2075` is totaled separately.

*"Tags can cap what a member spends, and the Claude Tag API manages them."* Both halves are wrong. A spend limit on each member is set with the Spend Limits API. The Claude Tag API, despite its name, changes Claude's settings in Slack, and those settings are unrelated to project tags.

*"Any Claude organization can use them."* The feature is for Claude Enterprise organizations. In a Claude Console organization, cost is broken down by workspace through the Usage and Cost Analytics API.